**MCP server checks in `claude plugin validate`**

`claude plugin validate` gained MCP server checks in Claude Code 2.1.281.

```bash
claude plugin validate
```

The command reports three kinds of problem:

- `.mcp.json` entries that would be silently dropped at load
- `${user_config.*}` references that are undeclared
- insecure URLs

All three checks concern MCP servers.